**Q: Smart Report trigger events: is there one field for org-wide vs. narrower scope?**

Yes, `scope_kind`. It appears on the `claude_insights_report_triggered` activity in Claude's Compliance API feed (`GET /v1/compliance/activities`) and says what the population of the Smart Report, an aggregate analysis of organization usage, was scoped to. It takes one of four values: `"attribute"`, `"groups"`, `"whole_organization"` or `"unspecified"`.

```json
{
  "type": "claude_insights_report_triggered",
  "report_id": "insr_01HX...",
  "scope_kind": "groups"
}
```

This excerpt omits the other fields. `scope_kind` is optional and nullable, and events recorded before the field existed don't have it set. A missing value on an older event therefore doesn't mean that the report covered the whole organization.